**`data`, `next_page` and `page` in List Memory Versions**

List Memory Versions (Claude API, beta) responds with two fields. `data` holds one page of `memory_version` objects from the memory store's history, sorted by `created_at` descending, so the newest comes first, with `id` breaking ties. `next_page` is the value to send as the `page` query parameter for the following page, and it is `null` once no results remain. The first request leaves `page` out.

```bash
curl "https://api.anthropic.com/v1/memory_stores/$MEMORY_STORE_ID/memory_versions?page=page_MjAyNS0wNS0xNFQwMDowMDowMFo=" \
    -H 'anthropic-version: 2026-10-21' \
    -H 'anthropic-beta: agent-memory-2026-07-22' \
    -H "Authorization: Bearer $ANTHROPIC_API_KEY"
```